Seeing `user` in the `source` field of a Claude Enterprise member's effective spend limit row means the cap was set for that person individually. Whatever their group, their seat tier or the organization default would have given them is set aside. The Spend Limits API calls this individual setting a per-user override, and the endpoint that creates it is `POST /v1/organizations/spend_limits`.